Writing a plugin's installation setting through the beta namespace of the Anthropic Go SDK uses a method called update, not set, from version 2.22.0 (2026-12-14) onward; the rename matched the non-beta name. It was part of the release that added plugins and plugin marketplaces outside beta. Because the API had stopped requiring it, the beta plugins methods dropped their beta header, `ce-plugins-2026-09-01`.